**Q: I've registered our token endpoint in Claude Tag, and the dialog moved to a second screen. What do these fields want?**

The second step of **Connect an authorization server** chooses the APIs and the bundle:

* **Resource** (optional): the API the returned access token should be scoped to, as an absolute URI such as `https://api.example.com`.
* **Scope** (optional): space-separated scopes to request.
* **Allowed API hosts**: hosts Claude may call with the token, such as `api.example.com`. A wildcard as the leftmost label matches any subdomain.
* **Access bundle**: the bundle that will hold the connection, which applies wherever the bundle applies. To create one, click **New bundle** if shown, enter a **Bundle name**, and click **Create bundle**.

Finish with **Connect server**.